Priya maintains a plugin for Claude Code and has just rewritten part of it. She tried it by hand a few times and it felt sharper, but a feeling is hard to show to the two colleagues who review her work. She wants numbers that someone else could get again.

The command for this is `claude plugin eval`. It takes a plugin's eval suite, meaning the set of test cases used to evaluate that plugin, and runs it against Claude Code. The results it returns are scored and reproducible, and they come in two forms: JSON and an HTML report.

```
claude plugin eval
```

Priya runs her suite with it. She now has scores to cite in the review, an HTML report for her colleagues to open, and the same results as JSON.